A process engineer at a payer is mapping how an automated review would move a request from arrival to the letter sent back to the provider, and he wants the stages drawn clearly before his team tries it.

The `prior-auth-review-skill` in Anthropic's anthropics/healthcare repository splits prior authorization review into two subskills that run in order. Subskill 1, Intake & Assessment, validates the data, extracts clinical information and assesses medical necessity. Subskill 2, Decision & Notification, takes that assessment and generates the authorization decision along with a provider notification. The final output of the workflow is called the Authorization Decision Package.

On his map, then, checking and judging the evidence belong to the first stage, and the decision and the letter belong to the second. The README describes the results as drafts that need human confirmation.